Marisol runs a small landscaping firm and has just had Claude build a pitch presentation. Her habit is to download it, open her cloud storage in another tab and upload it by hand. Vendor contracts travel the same route in reverse.

File transfers with connectors remove both detours. A connector links Claude to an outside app. With file transfers, Claude can send a file to that app, such as the presentation it just made, and it can save a file that the app offers, such as a contract to review with her. The app must be in the connectors directory and have file support.

The feature is in beta. It's rolling out gradually on Pro, Max, and Ultra plans, so Marisol may not have it yet. On Team and Enterprise plans it's off until an owner turns it on, and the Free plan will follow.